A student building a checker for the desk_agent eval in Anthropic's claude-cookbooks repository started by pricing the repair estimate, then found that one claim should never have reached pricing at all. He wants to know the proper sequence.

The desk settlement procedure in the manual of Acme Insurance, the eval's invented insurer, is meant to be worked in order. Its first five steps are 9.1 coverage in force, 9.2 exclusions, 9.3 which coverage responds, 9.4 adjusted repair cost and 9.5 total loss test. Each of the first three can end in the verdict DENY: 9.1 when coverage was not in force, 9.2 when an exclusion reaches the whole loss, and 9.3 when the policy does not carry the coverage that responds. Repricing the estimate in 9.4 and testing for a total loss in 9.5 come after those three checks.